# Questions and Answers on the proposal-builder Skill's Default Proposal

These answers describe the fallback layout that the proposal-builder skill in Anthropic's Small Business plugin gives Claude when a business owner has no template.

**What order does the document follow?**
It opens with a Header and then describes the job in four parts: What you asked for, What we'll do, What's not included, and Assumptions. Investment, Timeline and Terms follow. Next step and the Signature block bring the total to ten.

**Why repeat the customer's own request back to them?**
The skill's view is that customers scan for evidence that the vendor understood the job, and it says most proposals fail that test in their first paragraph. "What you asked for" answers this in two or three sentences, using the customer's words from discovery.

**What happens when the price rests on something uncertain?**
It goes under "Assumptions", in language that the customer sees, together with what happens if the condition proves wrong. One of the skill's examples assumes roof access by an existing ladder and adds USD 1,800 if a crane or lift is required; another has an electrical upgrade quoted separately. Stating the consequence in advance, the skill reasons, turns a dispute into a pre-agreed change order.

**How is the price itself shown?**
"Investment" splits it into lines that the customer recognizes as decisions. When options are offered, they are labeled clearly as tiers and the proposal names the one that it recommends.

**How many pages should all this take?**
Most small-business proposals should run two to four pages, and one page can do for a repeat customer's routine work. A response to a request for proposal (RFP) is as long as the RFP requires, since compliance beats brevity there and page limits are usually mandated.